**Q: I set a value in my TOML config for Anthropic's computer-use-best-practices quickstart and a different one in an env var. I assume the config file takes priority?**

It's the other way round: per-field environment variables layer on top of the TOML file, so the variable wins. This claude-quickstarts project lets you override any field of its `Config` dataclass without editing `constants.py`, in two ways. One is to copy `config.example.toml`, set the fields you want and point `CU_CONFIG` at the copy. The other is a variable of the form `CU_<FIELD_NAME>=value`. Both can go in `.env` or your shell. This one-off run turns off browser tools and raises JPEG quality:

```bash
CU_ENABLE_BROWSER_USE_TOOLS=false CU_JPEG_QUALITY=85 \
  python -m computer_use "open Notes and type hello"
```